How a rare schema mismatch shows up on Claude Opus 5.6 depends on the platform. Amazon Bedrock returns an error. Otherwise, a mismatched response from strict tool use or structured outputs can carry a stop reason that Claude Sonnet 5, Sonnet 5.5, Claude Opus 5.5, Opus 5 and Opus 4.8, 4.7, 4.6, 4.5 and 4.1 do not produce. Code migrating from those models needs the latest SDK version and revised response handling for that stop reason, `schema_enforcement_failed`.